# Annotated shell session: applying the idle limit on a stack with an egress file

The commands below restore idle cleanup on a Docker Compose deployment of self-hosted Claude Managed Agents after a rollback. Idle cleanup removes a session's `/workspace` files after a set idle time, and a rollback turns it off. The operator has confirmed that the running release is later than 0.17.x and that no recent restore is holding the change back.

```bash
# 1
unset ANTHROPIC_BASE_URL ANTHROPIC_API_KEY ANTHROPIC_AUTH_TOKEN
# 2
export COMPOSE_FILE=docker-compose.yml:docker-compose.egress.yml
# 3
export COMPOSE_PROJECT_NAME=agents-prod
# 4
docker compose up --build -d
```

1. Compose hands these three variables to the server if the terminal has them set, and the server then uses them for model calls. Clearing them prevents that.
2. This stack uses an extra Compose file. `COMPOSE_FILE` must name all of the files, so `docker-compose.yml` is in the list too. A stack with a `docker-compose.override.yml` would add it. A stack without extra files skips this line.
3. `agents-prod` is this team's custom project name. Skip the export if your stack has none.

Three things happen between lines 3 and 4. The operator copies the session files worth keeping, because sessions past the limit can lose them within minutes. Then `CMA_SANDBOX_WORKSPACE_KEEP` in the running release's `.env` goes back to the value written down before the rollback (or the line is deleted, if it was added only for the rollback). Last, the operator waits until no session is running.

4. Run from the running release's Compose directory, this command applies the limit. It stops running sandboxes as well, which is the reason for the wait.

The Kubernetes counterpart of this setting is `dispatcher.retentionDays` in the running release's sandbox values files.